`expires_in` sets the deadline for shell scripts that use Workload Identity Federation (WIF) on Google Cloud. The value, in seconds, comes back with the Claude API access token from `POST /v1/oauth/token`. A script that finishes within that window can use the token it got. One that runs longer must refresh on a timer and perform the exchange again by itself. The automatic renewal is something an Anthropic SDK provides when it is given a token provider.